**A fresh machine that needs to be made ready**

Preparing a new environment means installing packages and configuring settings, and afterward there may be builds and tests to run, files to manage, scripts to automate, or datasets to process with analysis scripts. All of this is command-line work. A developer who wants Claude to direct it through the Claude API, with the developer's own application executing each command, can use the bash tool (`bash_20250124`). Its use cases span environment setup, development workflows, system automation and data processing.